Curious about how much staff build on their own, a training coordinator named Amara wants two counts from her retailer's Claude Enterprise organization: the Plugins the company provides and the ones employees keep personally. An unfiltered list mixes both kinds together.

List Plugins (`GET /v1/organizations/plugins`) in the Claude API separates them with the optional `owner_type` query parameter. The value `organization` returns Plugins in the organization's plugin marketplaces, and `user` returns Plugins in members' personal plugin marketplaces. Amara runs the request once with each value; this one fetches the personal set:

```bash
curl 'https://api.anthropic.com/v1/organizations/plugins?owner_type=user' \
    -H 'anthropic-version: 2026-10-21' \
    -H "Authorization: Bearer $ANTHROPIC_API_KEY"
```

This endpoint sits in the Plugins API, which is closed to Claude Platform (Claude Console) organizations and to organizations with HIPAA readiness enabled.